A developer who needs the binding rules for URL-based client registration in the Model Context Protocol (MCP) should read the current MCP specification and its changelog. The proposal behind the feature is kept only as a record of the accepted design and does not reflect later protocol changes. That Final-status, Standards Track proposal is SEP-991, "Enable URL-based Client Registration using OAuth Client ID Metadata Documents", written by Paul Carleton and Aaron Parecki and dated 2025-07-07.